**Is it logged when an admin overrules a skill's security scan?**

*Short question: an admin approved a skill version the scanner flagged. Does Claude record that?*

Yes. The Claude Compliance API's activity feed, `GET /v1/compliance/activities`, returns a `claude_skill_security_scan_override_updated` activity when an administrator allows a skill version in spite of its security scan's verdict. The same activity type also covers the reverse case, when that allowance is revoked. There is one exception to watch for. If the skill works as a plugin, the decision is logged as `claude_plugin_security_scan_override_updated`, and the skill type is not recorded for it. To catch both cases, pass both types in the `activity_types[]` query parameter, which filters the feed by activity type.